Handover notes at a small ferry operator are due by the evening crossing, and the night technician needs a checklist. The credential that links Claude to the sailing schedule tools was exposed, an admin has cancelled it, and the office server is offline.

That server runs a Claude Enterprise MCP tunnel on Docker Compose, and the cancelled credential is its connect token. A host whose token was revoked stays disconnected until it gets a new one. With the replacement from the Owner in hand, the technician works in the install's deployment directory:

1. Write the new token to `data/connect-token`.
2. Recreate the `tunnel-client` service with `docker compose up -d --force-recreate --no-deps tunnel-client`.
3. Read `docker compose logs tunnel-client`, looking for `relay authenticated` and no `at capacity` line.

If the log shows otherwise, the cause is to be found among the tunnel client errors.